**Comparison: how long Anthropic keeps records about a self-hosted Agent Proxy**

When Claude's outbound requests pass through a self-hosted Agent Proxy, Anthropic can hold several kinds of record with different lifetimes. The first two rows concern Claude Tag (Claude in Slack). The remaining rows apply to claude.ai/code sessions as well.

| Record | Contents | Lifetime |
| :- | :- | :- |
| Network events | One entry about an outbound request | Deleted after the applicable data retention period or 7 days, whichever is later; without such a period, can stay until the organization is deleted |
| Usage records, for requests using a saved credential, even one holding only a secret reference | Identifiers, service type, Anthropic's decision, keyed hash of the host; no path, headers or body | No set expiry; retention period doesn't apply |
| Service logs of the proxy's calls | Time, status, user agent, connecting network address, sometimes the destination, and organization, environment, session and account IDs | Retention period doesn't apply; a copy can sit in Anthropic's analytics systems |
| Agent Proxy keys | Label, creator and dates, never the key | Until the organization is deleted |
| Revoked keys or tokens | A record of each | No set expiry |
| Fetches, pushes and pull requests through Anthropic-managed git | Identifiers; fetch and push records can include a repository-name hash; pull request records include repository and branch names | Retention period doesn't apply |

Deleting a session through the Compliance API can remove its network events sooner, but other deletion routes can leave them in place.

Anthropic also copies saved-credential details, such as allowed hosts, type, creator and last use, but not the secret, to its analytics systems. It can keep records with identifiers for credential sign-in failures and for tokens it issues for model calls.